For logs that show a human-readable sentence like `Agent not found.` in place of a full Claude API error body, two adjustments are needed in the `ant` CLI: keep only the `error.message` field, and strip its quotes. Select the field with `--transform-error error.message` and remove the quotes with `--raw-output`:

```bash
ant beta:agents retrieve --agent-id agent_011CZZVDfwpymJkThABEftc3 \
  --transform-error error.message --raw-output
```

Should the complete response body appear anyway, the transform expression matched nothing, since that is the CLI's fallback in that case.